CONNECTORS.md, the file describing the MCP server connectors of the Zoom Plugin for Claude, closes with two notes. If a command or skill mentions connectors and none are connected, work should continue in standalone mode using the reference docs. Anyone unsure which connector is relevant should start with `/setup-zoom-mcp`. Standalone mode means that Claude uses the Zoom skills and reference material bundled with the plugin.